"Confirm Required Credentials" is step 2 of the Meeting SDK Web 5-Minute Preflight Runbook in the Zoom plugin for Claude. It lists three groups of items for a Zoom Meeting SDK Web integration. The first is the Meeting SDK app credentials, a Client ID and Secret. The second is a Meeting SDK signature/JWT (JSON Web Token) generated by the backend. The third is the meeting identifiers, `meetingNumber` and password, along with a ZAK, the credential used for host start flows, when one is needed.